**When a request goes beyond file transcription, which other skills does the Zoom plugin's `scribe` skill hand off to?**

The `scribe` skill, the reference for Zoom AI Services Scribe in the partner-built Zoom plugin (`anthropics/knowledge-work-plugins`), chains to sibling skills according to the need:

- Hardening webhook verification goes to `webhooks` (`../webhooks/SKILL.md`).
- A real-time live transcript or live media goes to `rtms` (`../rtms/SKILL.md`).
- Routing across Zoom products goes to `general` (`../general/SKILL.md`).

Stored Zoom recordings are a fourth case, handled by pairing `rest-api` with `scribe`. On the live case, the skill notes that `scribe` does not expose a documented real-time streaming API surface.